# `isDxtEnabled` and `isDxtSignatureRequired` (deprecated)

`isDxtEnabled` and `isDxtSignatureRequired` are the older names of two Claude Desktop extension settings. Claude Desktop v1.40609.0 (2026-08-27) deprecated them in favor of `isDesktopExtensionEnabled` and `isDesktopExtensionSignatureRequired`. The old names were accepted until October 7, 2026, 12:00 PM Pacific Time. After the cut-off they are unreadable, so extensions are disabled, or only signed extensions load, until the name in the configuration is updated.